Two dollars less per million input tokens and ten dollars less per million output tokens: that is the base-price gap between the two Fable models on Claude Platform. The more expensive one, at $10 input and $50 output, is Claude Fable 5.1, a legacy model that remains available. The cheaper one, at $8 input and $40 output, is the model that Anthropic suggests Claude Fable 5.1 users consider moving to. Its name is Claude Fable 5.2, and it is the current Fable model.